**WideSearch keeps coming up in Anthropic's Claude cost results and I've never heard of it. What does it test, and how big was the run?**

WideSearch is a benchmark of broad web-research tasks, introduced by Wong et al. in 2025 in "WideSearch: Benchmarking Agentic Broad Info-Seeking" (arXiv:2508.07999). Grading looks at a table with many rows and scores how complete and how accurate it is.

For its guide to optimizing for cost and intelligence on Claude Platform, Anthropic ran 200 problems with 3 runs per configuration, on August 1 to 2, 2026. WideSearch is one of four benchmarks behind the Claude Fable 5 effort results. The guide's cost-concentration chart comes from a separate, smaller run of 20 problems with 3 runs each.